A code-review bot's Console shows a software consultancy as linked, but the bot's database holds no connection ID and no tokens for it. The response carrying them was lost when the call timed out.

Under Linked billing, a Claude Platform OAuth beta feature, the code exchange returns OAuth tokens only once, so recovery depends on the scopes the app asked for. With `billing:attribution` alone, the developer sends the consultancy to approve again with the same scope. The new exchange returns the same connection ID and a new access token.

If the app also asked for `offline_access`, the scope that yields a refresh token, approving the same scopes again returns `invalid_grant` and leaves the connection as it was. The developer must unlink the consultancy and have it link again to get new tokens.